**Q: I use VoiceOver, and in an older Claude Desktop my VoiceOver commands kept popping open Quick Entry. Has screen reader support improved since then?**

It has. Claude Desktop v18.19841.1 (2026-12-01) improved screen reader support in several places, and your problem was one of them: VoiceOver commands stopped opening Quick Entry.

The release also gave names to Quick Entry's controls on macOS and to its window on Windows and Linux. The "Couldn't connect to Claude" screen and the crash screen began taking focus. And after a screen reader reaches a blank area, pressing Tab now returns you to Claude.